A wrong base URL, or a VPN or firewall standing between your machine and the organization's LLM gateway, leaves Claude Code with no response, and it often goes quiet for a while as it retries with backoff. Sending a curl request to the gateway exposes the same cause without the wait. After that, verify the URL and network route with your gateway team. Claude Code eventually shows `Can't reach the API server — check your internet or DNS (ENOTFOUND)` for an unresolvable hostname, or `Connection refused — a firewall or proxy may be blocking it (ConnectionRefused)` when the address doesn't answer. The parenthesized code can differ.